A graduate student writing about how security firms hunt for flaws in software wonders whether any of them use a language model on the code itself. Trail of Bits is one example. According to its entry in Powered by Claude, Anthropic's curated directory of businesses that use Claude, the company uses Claude to enhance program analysis for security and vulnerability research in source code. The stated target of that work is source code, which matches the student's question. When she cites the entry, she should attribute the description to Trail of Bits's own listing. The directory files the company under three categories: Cybersecurity, Data and analytics, and Coding tools.